**Replacing `bash` and limiting the web tools**

`bash`, `web_fetch` and `web_search` each need attention when a Claude Managed Agents (beta) agent handles text written outside your team. If the agent reads tickets, emails or uploads while holding `bash` with a credential, swap `bash` for a custom tool, run by your application, that does one thing. If `bash` has to stay, set its permission policy to `always_ask` and approve each call. If the agent reads webpages or search results and can also write files or change records, turn the web tools off or limit them to sites you operate or trust.